Upgrading from Claude Mythos 5.1 to Claude Mythos 5.2 looks like a one-line change for a bridge-inspection report writer on Amazon Bedrock. The tool reasons hard about defect notes, then drops effort to format tables while keeping its cache.

That drop uses per-message effort, a Messages API beta (`mid-conversation-output-config-2026-07-01`) where a `system` message with empty `content` carries `output_config.effort`. The two Mythos versions sit on different Bedrock lists: Mythos 5.1 is listed on Amazon Bedrock, and Mythos 5.2 on Amazon Bedrock (`bedrock-runtime`). The upgrade therefore means moving to the InvokeModel API, which takes the beta value in the request body's `anthropic_beta` array.

Both versions also support the feature on the Claude API, Google Cloud (both managed options) and Microsoft Foundry (hosted on Anthropic). Neither is listed for Claude Platform on AWS or Microsoft Foundry (hosted on Azure).